**Section 8.3.5 Adverse Event Reporting in Anthropic's clinical trial protocol skill**

Section 8.3.5 of Anthropic's clinical trial protocol skill divides adverse event (AE) reporting among participant, site and sponsor. Participants are told to report new symptoms immediately and receive a 24/7 contact number on a wallet card. Sites document all AEs in the medical record, which serves as source documentation, and in the electronic Case Report Form (eCRF), within 24 hours of becoming aware of them. Non-serious AEs reach the sponsor by scheduled data transmission, typically weekly or monthly, and the sponsor monitors the data for trends and signals.